An operations analyst at a furniture retailer keeps an inventory of what each Claude add-on exposes. A colleague has asked for one that passes written updates between teammates, and the analyst needs the exact names of the tools that deal with those updates.

The add-on is Jetpost, a plugin in the Claude marketplace described as a shared inbox for a user, their team and their AI. Among the tools on its listing, eight name notes, comments or activity:

```
create_note
get_note
edit_note
append_to_note
mark_notes
add_comment
list_activity
list_changes
```

Notes are the items Jetpost users send to teammates, share by email and hand off with context, and teammates reply, comment and edit in the same note. The analyst can copy these eight identifiers into the inventory as one group, apart from Jetpost's tools for workspaces and components.